A network engineer receives a ticket asking which outbound hosts to open so that online lookups work in Claude Desktop on third-party (3P). The answer for her perimeter firewall and proxy depends on where the search runs.

Provider-side Web Search, executed by the inference provider, needs no host beyond the inference endpoint. The built-in `websearch` server runs in the desktop app, so it needs its search provider's host:

| `provider` | Host |
| - | - |
| `brave` | `api.search.brave.com` |
| `tavily` | `api.tavily.com` |
| `exa` | `api.exa.ai` |
| `custom` | The host of `customUrl` |

Image search with Brave also needs `imgs.search.brave.com`. She doesn't have to assemble the list from memory, since the **Egress** section of the in-app configuration window lists these hosts. The `allowedEgressHosts` setting is a separate matter and doesn't limit web search.